A shell command run by an agent in a self-hosted Claude Managed Agents sandbox is not held back by the SDK's directory lists. A folder placed in `read_only_roots` is refused by the `write` and `edit` tools, yet that setting has no effect on `bash`, and neither does leaving a folder out of `allowed_roots`. Covering only file tools is the defined scope of the confinement that `AgentToolContext` provides.